**Q: Can the order in which I run eval variants skew cost and speed results on the Claude API? Seems like it shouldn't matter.**

It can, through prompt caching. If one variant runs against a warm cache (its requests get cache hits) and another runs cold, part of the cost and latency gap between them comes from run order and says nothing about the variants themselves. The cache hit rate has to be comparable across everything you compare. To check, record cache-read tokens per row from the response's `usage` block and work out the cache-read share for each variant. Flag any comparison where that share differs materially, and treat its cost and latency differences as suspect.